Among the failures of a Claude-powered subtitle-cleanup tool, some eval cases stopped with a rate-limit error, while others completed with a score of zero and an empty output. The developer counts the first group as plumbing trouble and the second as bad answers.

Both groups belong together. In the `/claude-api hillclimb` workflow, a stalled tuning loop gets its failures sorted by root cause, and the harness/infra bucket covers problems in the machinery that runs the eval. One form is a case that errored before the model produced a scorable output: an auth failure, a timeout, a rate limit, or environment setup. The other arises because some harnesses score the failure instead of erroring it. Those zero-scored cases are recognized by infra markers in their transcripts: retries exhausted, stall ceilings, empty outputs. The remedy is to fix the harness, since editing the prompt can't move these cases.